**Odd bug: a few hard prompts to Claude Sonnet 5.6 come back with no answer text. No error either, it just hits my token limit. What's happening?**

The likely cause is thinking. On Claude Sonnet 5.6, thinking tokens count toward `max_tokens`, and the model can reach that limit while still reasoning, before it has written an answer. This happens most at `max` effort.

There are two fixes. Lower the level in `output_config.effort`, since lower levels spend fewer tokens. Or increase `max_tokens`, which can go up to 128,000 tokens. When the limit is large, stream the response. Switching thinking off is not available as a fix, because adaptive thinking is always on for Claude Sonnet 5.6.